`bucket_width=1m`, `bucket_width=1h` and `bucket_width=1d` are the three ways to size the intervals in which `/v1/organizations/usage_report/messages` aggregates usage. Each has its own job:

```text
bucket_width=1m   minute-level analysis
bucket_width=1h   daily patterns
bucket_width=1d   weekly or monthly reports
```

The parameter goes in the query string. The endpoint is the usage half of Claude Platform's legacy Usage and Cost API, which serves Claude Console organizations and requires Admin API credentials.